**Q: New to workflow phases here. My dashboard shows a green check beside a phase's name when `workflow_run.phase_ended` arrives. Anything wrong with that?**

**A:** There are two problems. First, the check claims too much. In Claude Managed Agents (beta), phase events tell you only which phase of a dynamic workflow run is open, not whether its work finished. A phase still open when the run ends also gets a `phase_ended`. To learn how the run ended, read `result` on `workflow_run.status_ended`.

Second, don't use the name as the row's key. Phase names aren't guaranteed to be unique, so two phases could collide in one row. Tell phases apart by `id`, which each entry of the run's `phases` list has, and use `name` only as a display label.